**Q: I run programs and do all the fundraising at our small nonprofit. What can Claude realistically take off my plate?**

Claude for Nonprofits has a plugin of fundraising skills, used in Claude Cowork, that handles the first pass of the work. The skills can find funders that give to your cause, check those funders' eligibility requirements, pull figures from past proposals into a new draft, choose a story for your appeal, and compare your outcomes and spending with your award letter. Treat the result as research or a first draft built on your organization's documents. You still review it before you use it. That help is well suited to the last months of the year, when grant deadlines and the year-end appeal land close together.